Cowork sessions that used a connector while Chat and Cowork unified (Cowork's features inside claude.ai chat) was turned on have their own count in the Claude Enterprise analytics API. Call `GET /v1/organizations/analytics/connectors`, the Get Connector Usage endpoint, and look at `distinct_session_connector_used_count` inside `chat_cowork_unified_metrics.sessions`. Its definition mirrors the count with that name under `cowork_metrics`. Two caveats apply: in date-range mode (`starting_date`/`ending_date`) the number is an approximation with typical error under 2%, and an aggregated row shows null when the distinct count cannot be computed.